Token counting through `messages/count_tokens` works as a check before a request goes to Claude. The `input_tokens` value it returns helps you keep a prompt inside the model's context window and helps you stay within the rate limits of your usage tier. Treat the value as an estimate, because the input tokens actually used at message creation might differ by a small amount.